**Q: New to this. How do I tell who a row belongs to in Claude Code usage data?**

Read the `actor` field. The Claude Code Analytics API identifies users in one of two ways, depending on how they authenticated. A `user_actor` contains `email_address` and represents someone who authenticates through OAuth, which is the most common case. An `api_actor` contains `api_key_name` and represents someone who authenticates with an API key. This Python helper handles both for a record from the response's `data` list:

```python
def actor_label(record):
    actor = record["actor"]
    if actor["type"] == "user_actor":
        return actor["email_address"]
    return actor["api_key_name"]
```

One actor can have several records for the same day, so add them up to get that actor's daily totals.